**Q: It turns out our org can't use Claude's Batch API in our EFS workspace, and we have a pile of prompts to get through. Is there a workaround?**

Yes: send each request on its own through the Messages API. That route is open to organizations that can't use the Batch API in a workspace on Enterprise Frontier Safeguards (EFS, in beta), and also to those that can but want to avoid its limits.

The limits are worth knowing. Your team can't review batch requests, because a batch has no Transcript, which is the readable copy of a prompt and response. Batches also aren't eligible for Zero Data Retention: Anthropic stores their prompts and responses outside your bucket for up to 29 days.